**My parser assumes every reply starts with `SUMMARY:` because the system prompt demands it. Can I skip validation?** *It never needed any when we used a prefill on Claude Opus 4.5.*

Keep a check. The prefill fixed the opening because you wrote it yourself in a final `assistant` message and Claude Opus 4.5 continued from there. An instruction in the system prompt, the Messages API request's `system` field, doesn't guarantee how the response starts. Inspect the text before parsing it, as in this Python snippet:

```python
text = next(block.text for block in message.content if block.type == "text")
if not text.startswith("SUMMARY:"):
    raise ValueError("Unexpected start of response")
```

Here `message` is the result of `messages.create`. Replace the exception with whatever handling suits your application.